A custom tool in the Claude beta Messages API can be held out of the initial system prompt and brought in later. In that arrangement, the only thing that loads the tool is tool search returning it through a `tool_reference`. The setting that turns this on is an optional boolean on the tool definition (`BetaTool`), written as `defer_loading: true`.

```json
{
  "name": "get_weather",
  "description": "Returns the current weather for one city.",
  "input_schema": {"type": "object"},
  "defer_loading": true
}
```